**What goes in the sandbox for a Claude Fable 5.1 vision agent?**

*We already run containers for other jobs. Now I want one for reading crowded dashboard screenshots and some screen recordings.*

Two things: the raw images or videos themselves, and basic image-processing libraries such as PIL and OpenCV. Then run Claude Fable 5.1 as an agent with access to that container. This arrangement gives the full vision benefit on complex visual inputs, because Claude Fable 5.1 works best on them when it can analyze, crop, and visually check its reading in repeated steps. For any project where running a container is too much overhead, an image-cropping tool on its own also helps, though the agent-with-container setup is what delivers the full benefit.